A procurement analyst at a manufacturing company is asked whether staff can link their Scribe account to Claude under the company's current contract. She needs to know which customers qualify before anyone tries to set it up.

The connection in question is Scribe MCP, listed in the Claude marketplace, and its availability depends on what the customer has with Scribe. Scribe MCP is available to Scribe customers on Optimize, or on Capture (Enterprise Grid / Global). Her check therefore has two branches. If the company is on Optimize, it qualifies. If the company is on Capture, she needs to confirm that it is Enterprise Grid or Global, because the listing attaches those names to Capture. Once eligibility is confirmed, a user can follow the "Add to Claude" link on the Scribe MCP page.